# How to configure a session with the Zoom Events API

Sessions is the biggest tag in the Zoom Events API inventory that ships with the partner-built Zoom plugin for Claude, at 15 operations. The steps below use paths relative to `https://api.zoom.us/v2`. Zoom defines scope names per operation, so check the Zoom API Hub page for each operation's exact scopes before you implement it.

**1. Create the session.** Send POST to `/zoom_events/events/{eventId}/sessions` (`createEventSession`). A GET on the same path lists the event's sessions (`getEventSessionList`).

**2. Inspect or change it.** On `/zoom_events/events/{eventId}/sessions/{sessionId}`, GET returns the session information (`getEventSessionInfo`), PATCH updates the session (`updateEventSession`), and DELETE removes it (`deleteEventSession`).

**3. Set interpreters and polls.** Both are written with PUT, which creates or updates them:

```
PUT /zoom_events/events/{eventId}/sessions/{sessionId}/interpreters
PUT /zoom_events/events/{eventId}/sessions/{sessionId}/polls
```

The operation IDs are `updateSessionInterpreters` and `updateSessionPolls`. To list what is there, use GET on the same paths (`getSessionInterpreterList` and `getSessionPolls`).

**4. Adjust the livestream.** Read the configuration with GET on `/zoom_events/events/{eventId}/sessions/{sessionId}/livestream` (`getSessionLivestreamConfiguration`), then change it with PATCH on that path (`UpdateSessionLivestreamConfiguration`).

**5. Manage reservations.** One path, `/zoom_events/events/{eventId}/sessions/{sessionId}/reservations`, takes three methods. POST adds reservations (`AddSessionReservations`), GET lists them (`ListSessionReservations`), and DELETE deletes them (`DeleteSessionReservations`).